Logging the usage of each streamed Claude request is a job for the assembled message, and so is finding out which tools Claude called or why it stopped. Java code should not concatenate the deltas, meaning the fragments of the reply, on its own. Instead, hand all events from `client.messages().createStreaming(params)` to the Anthropic Java SDK helper that builds the final `Message`, for example through `.peek(accumulator::accumulate)`, and call `accumulator.message()` once the stream has ended, since it throws before then. That helper is `MessageAccumulator`.